**Task commands connect directly on Linux**

A `pip` or `curl` command run in a task on a Linux device goes out directly, whatever proxy the system is set to use. The same command on macOS or Windows is subject to the OS proxy settings (on Windows, the user's own), and a proxy auto-configuration script is evaluated for each request by the sandbox. The difference belongs to the sandboxed shell of Claude Desktop on 3P, which receives no proxy settings at all on Linux.